**What to do when one Claude Managed Agents sandbox answers another's ping**

An answered ping between sandbox pods of self-hosted Claude Managed Agents on Kubernetes means pings need blocking on the nodes. Check `ip link` first. If the pods' interfaces have a `master`, that name replaces `veth+`; otherwise use their prefix followed by `+`. On k3s with master `cni0`, the rules are:

```bash
iptables -w -t mangle -I PREROUTING 1 -i cni0 -p icmp --icmp-type echo-request -j DROP
ip6tables -w -t mangle -I PREROUTING 1 -i cni0 -p ipv6-icmp --icmpv6-type echo-request -j DROP
```

Each sandbox node needs them now and on every boot. A repeated ping should then report `100% packet loss`.